EmailSearcher was the class in the TypeScript implementation of the email-agent demo, version 1.0.0, released on 2025-08-01 in the anthropics/claude-agent-sdk-demos repository. That version was the initial release of the Email IMAP Search Script. The same release also provided API documentation for the EmailSearcher class and unit tests for its functionality.